Discounting, cancelling and changing customer subscriptions are tasks that show up in the tool names of one ecommerce plugin in the Claude marketplace. For discounts there are `apply_subscription_discount` and `apply_subscription_item_discount`; for ending a subscription there is `cancel_subscription`; and for changes there are `change_subscription_item_plan`, `change_subscription_item_variant` and `change_subscription_plans`. All six appear in the tool list of the Subbly plugin, whose listing describes Subbly as an all-in-one ecommerce platform.